**My code assumes every item from the memory list call is a memory document, and it breaks on some of them. Is the response mixed?**

Yes. ListMemories in Claude Managed Agents (beta), `GET /v1/memory_stores/{memory_store_id}/memories`, returns items of two types: `Memory` and `MemoryPrefix`. A `Memory` is one of the text documents kept at a `path` in the memory store, and your code has to handle `MemoryPrefix` items separately instead of treating them as documents.

Two filters shape what comes back: `path_prefix` and `depth`. Use `path_prefix` to limit the listing to paths that begin a certain way. The call also accepts `view: "basic"` or `view: "full"`, which decides whether `content` is populated. Send it with the `agent-memory-2026-07-22` beta header.